A reconcile call is the extra consult that Anthropic's Haiku coding prompt requests when evidence and advice disagree. With the Claude API's beta advisor tool, a Claude Haiku 4.5 executor may have retrieved data pointing one way while the stronger advisor model points another. The prompt forbids switching silently and has the executor surface the conflict: "I found X, you suggest Y, which constraint breaks the tie?" The advisor saw that evidence but may have underweighted it, and one more call is cheaper than committing to the wrong branch.